**plan-zoom-product: related skills and CONNECTORS.md**

`plan-zoom-product`, the Zoom-surface selection skill in the partner-built Zoom plugin for Claude, lists three related skills: `start`, `choose-zoom-approach` and `design-mcp-workflow`. Near the top of its `SKILL.md` it also carries a note that points to `CONNECTORS.md`. That file is the place the skill names for two situations: encountering unfamiliar placeholders, and needing to check which tools are connected.